# How to vet a cloned repository before trusting it in Claude Code

Workspace trust is the approval you give Claude Code for a folder. It matters most for code written by someone else, because a trusted folder's files can run commands on your computer, for example through hooks or the `apiKeyHelper` setting.

1. **Find the configuration.** Locate every `.claude/` folder and every `.mcp.json` file in the repository. Search the subdirectories as well as the top level.
2. **Read each one.** Look for anything that executes a command, and check what the project's `.claude/settings.json` asks for.
3. **Note what accepting will switch on.** The `permissions.allow` rules and `permissions.additionalDirectories` entries in that file grant capability, so they stay inactive until you accept the trust dialog for the folder. The project's `deny` and `ask` rules only restrict, and they apply regardless of trust.
4. **Start a session that can ask you.** Run `claude` in an interactive terminal to see the trust dialog. The VS Code extension requests the same trust before it starts a session, in a dialog titled `Trust this folder in Claude Code?`. No dialog appears in `claude -p` or SDK sessions.
5. **Accept with the reach in mind.** Claude Code keys the trust on the git repository root, so it applies wherever in the repository you later run `claude`, and it survives a branch switch. A git repository nested inside, such as a submodule, is not covered. In a worktree of a standard clone, the main checkout's root is the one that counts.